The Skills API is the part of the Claude API through which developers upload and manage custom Agent Skills, their own folders of instructions, scripts, and resources for Claude. Its reference comes in two pieces. The Skill management API reference describes CRUD (create, read, update, delete) operations for Skills, and the Skill versions API reference describes version management. Anthropic's pre-built Skills are maintained by Anthropic instead.